**What a resumed Resumable Messages response contains**

Resumable Messages (beta, Claude API) delivers an interrupted block whole once the turn resumes. The block has the output from before the pause together with the new output. A `stop_reason` of `end_turn` means that the turn is finished. For example, a turn can consist of a `thinking` block from the first response and a full `text` block from the second.